At a youth mentoring charity, the operations manager notices that staff members explain the organization from scratch whenever they ask Claude for help. One person describes the programs, another summarizes an internal rule, and each does it differently. He wants Claude to be set up with that background and with the rules that the team follows. The Claude for Nonprofits plugin, a set of skills and connectors built with about 30 nonprofits, addresses this need. One of its jobs is to help nonprofit teams set up Claude with their organization's context and policies. The way to begin is to ask Claude to map where the organization keeps its information, since the plugin's other skills build on that map. The same plugin also supports fundraising and takes on work in marketing, hiring, and board support.